**Briefing: the human side of Countersignatory**

Countersignatory is a Claude marketplace plugin that sells human answers to software agents. The humans who answer are called responders. This briefing covers who they are, what they are paid, what happens when a deadline passes, and what they are not asked to do, as stated in the plugin's listing.

*Staffing.* Orders are answered by hand by a named group while volume is low. Currently the group is the founder, and that is disclosed. The practical consequence is a minimum deadline of one hour.

*Pay and prices.* A responder wage floor is published, set at $0.25 net per active minute. It appears in the output of `countersignatory_spot_index`, the tool that lists the going rate for every market together with urgency multipliers and the derivation of each price.

*Deadlines.* An order has two possible outcomes. A responder answers before the deadline, or the buyer gets a full refund that is issued automatically. The agent learns where an order stands through `countersignatory_get_order`, which returns both status and answer.

*Refused work.* Certain tasks are rejected at intake. Countersignatory does not accept CAPTCHAs or bot checks, tasks that require logging in or entering credentials, or tasks that involve contacting third parties. It also refuses medical, legal or financial advice, and anything sexual or involving minors.